**How do I pull a plugin from everyone in Claude for Government? Does it vanish from their machines?**

On the **Plugins** card under **Settings > Config**, click the plugin's remove icon and save the change. Claude for Government then stops delivering it. For members who already have it, Claude Desktop removes the plugin the next time it syncs your organization's plugin list, which happens at startup and periodically while the app runs.

Older clients are the exception. Claude Desktop versions earlier than 1.46388.1 hold on to the plugin, including its hooks (which run automatically at set points in a session), until the member removes it.